**Code review: reference links in a Python script for Claude on Amazon Bedrock**

The pull request adds a script that calls Claude Opus 4.6 through Amazon Bedrock's `bedrock-runtime` endpoint with Anthropic's Python SDK. Its header comment is meant to send future maintainers to cost information.

```python
# Install: pip install -U "anthropic[bedrock]<2"
# Costs: see the AWS blog post "Introducing Claude Sonnet 4.5 in Amazon Bedrock"
from anthropic import AnthropicBedrock

client = AnthropicBedrock(aws_region="us-west-2")

message = client.messages.create(
    model="us.anthropic.claude-opus-4-6-v1",
    max_tokens=256,
    messages=[{"role": "user", "content": "Hello, world"}],
)
```

**Comment on the install line.** Keep the `<2` bound. The latest SDK sends API version `2026-10-21` by default, including through Bedrock. Claude Opus 4.6 does not support that version on Bedrock, and requests that send it can return a 400 error. The command as written installs the last major version before that API version.

**Comment on the costs line.** Please change this reference. The cited article is the blog post in which AWS announced Claude Sonnet 4.5 on Amazon Bedrock, while this script calls a different model. Cite the dedicated pricing resources instead. AWS has two of them:

- The Amazon Bedrock pricing page: https://aws.amazon.com/bedrock/pricing/
- The Bedrock pricing guide in the AWS documentation: https://docs.aws.amazon.com/bedrock/latest/userguide/bedrock-pricing.html

**Comment on a missing reference.** Anthropic also publishes pricing details that bear on Claude on Bedrock. They are in Anthropic's documentation under the heading "Cloud platform pricing", and they come in addition to the two AWS resources, so the header should name all three.

Suggested replacement:

```python
# Costs (AWS): https://aws.amazon.com/bedrock/pricing/
# Costs (AWS docs): https://docs.aws.amazon.com/bedrock/latest/userguide/bedrock-pricing.html
# Costs (Anthropic docs): "Cloud platform pricing"
```